**When the older usage and cost reports became legacy in the Anthropic C# SDK**

The older usage and cost reports in the Anthropic C# SDK were labeled legacy on 2026-10-23, at the moment when usage and cost reports by dimension were added. C# developers gained support for message threads in that same release. Anyone looking for the version that introduced message threads or the dimension-based reports will find both in 13.2.0.